**How Notion represents formatted text, mentions and equations**

Bold, italic, strikethrough, underline, code and color are set in Notion through an optional `annotations` field. Color may be `default`, `gray`, `brown`, `orange`, `yellow`, `green`, `blue`, `purple`, `pink` or `red`, or any of these with `_background` appended. A reference to a user, page, database, date or link-preview has type `mention`, a formula such as `{"expression": "e=mc^2"}` has type `equation`, and the common case is `text`. Alongside `type` sit a same-named payload, `plain_text` and `href`. The notion-api reference in anthropics/claude-tag-plugins calls these rich-text objects, and arrays of them make up block content, page and database titles and `rich_text` properties.